**`client.beta.organization.service_accounts.create()`**

`service_accounts.create()` creates a service account in an Anthropic organization through the Claude Admin API. In the Python SDK (releases from August 26, 2026 on) it takes a `name` and an `organization_role`.

```python
sa = client.beta.organization.service_accounts.create(name="inference-worker", organization_role="developer")
```

This endpoint rejects API keys. Like the workload identity federation (WIF) endpoints for issuers and rules, it requires an `org:admin` OAuth token, which the default client reads from `ANTHROPIC_AUTH_TOKEN`.